Hannah maintains internal tools at a retailer that uses Claude through Microsoft Foundry. She works with Claude in the terminal and in her editor, and she has been keeping two copies of the provider's configuration values that slowly drift apart.

A single file can hold them. For a third-party provider (Amazon Bedrock, Google Cloud's Agent Platform, or Microsoft Foundry), the environment variables from the provider's guide go in the `env` block of `~/.claude/settings.json`. Variables saved there reach both the Claude Code extension for VS Code and the Claude Code CLI. `CLAUDE_CODE_USE_FOUNDRY` is one example of such a variable. Saving them is the last of three setup steps for the extension: Hannah first checks **Disable Login Prompt** (`claudeCode.disableLoginPrompt`) in VS Code's settings and follows the Microsoft Foundry guide.